When a reply on an Anthropic Python SDK message thread (beta) ends before it is complete, which is possible under the `resumption-2026-10-08` beta with `resumption` enabled, the way to continue depends on what was running. A stopped `thread.tool_runner()` is continued by calling `thread.tool_runner()` once more. An ordinary turn is continued by an empty `send()`:

```python
thread.send()  # no messages: resume the stopped reply
```

Neither route is open to a runner from `client.beta.messages.tool_runner()`, because its thread isn't exposed.